A newly hired engineer opens a folder in a huge shared repository and finds that the reasons behind the code live only in the memories of longtime colleagues. Brex handled this with a Claude Code best practice that Anthropic's October 2025 article calls Structured Context Management. Each major directory in Brex's monorepo, its single large code repository, has its own `CLAUDE.md` file containing domain-specific context. The background for an area therefore sits in that area's directory. As a result, new Brex engineers can understand Mastercard integration details or banking regulations without relying on tribal knowledge, the unwritten information passed between coworkers. The practice was one of several that became standard as Claude Code adoption spread across Brex.